Imagine wanting CI on one repository's release branch to call the Claude API while sibling repositories, feature branches and pull requests get nothing. With Workload Identity Federation (WIF) for GitHub Actions, two fields in the federation rule cover that goal. Excluding the other repositories in the organization is the job of a `subject_prefix` that names the repository, `repo:your-org/your-repo:*`. Excluding pull-request runs and feature branches is the job of a `ref` entry under `claims`, set to `"refs/heads/main"` or to whichever branch you release from.